**Q: I often have uncommitted changes lying around. Does Claude Code's auto mode know that before it allows a hard reset?**

It does get that information. Before a command that could discard uncommitted work, the auto mode classifier, which reviews each tool call in place of a permission prompt, sees the repository's current git status. Anthropic's example of such a command is:

```
git reset --hard
```

Seeing the status lets auto mode know what is being reset. Anthropic listed this check before destructive git actions among recent auto mode safety features in its August 7, 2026 announcement that auto mode would become the default in Claude Code for Pro, Max, Ultra, and Team plans.